**MCP's extension stages remind me of Kubernetes. Is there a connection, or am I imagining it?**

There is a link, by way of an earlier proposal. SEP-2596 left "feature maturity tiers" as an open question for the Model Context Protocol (MCP) and pointed to the alpha/beta/GA model in Kubernetes. SEP-3392, created on 2026-09-25, answers that question, and its answer covers extensions specifically.

MCP's stage names differ from the Kubernetes ones. An extension begins as Experimental, may advance to Beta, and then either becomes Stable as an extension or is promoted into the core specification.